The product-description writer for a secondhand bookshop began as a script on one person's laptop. It is now moving into a container on a server, where nobody will be around to click through a browser window.

The `ant` CLI for Claude Platform accepts several credential sources: interactive sign-in, API keys, named profiles and Workload Identity Federation. Where the code runs decides the choice here.

On the laptop, interactive sign-in fits, because it is intended for local development and scripting on your own machine:

```bash
ant auth login
```

That command runs a browser-based OAuth flow against the Claude Console, with a person completing it. The container is a non-interactive workload, in the same group as CI and servers, and for those Workload Identity Federation is the option to use instead. The developer can keep signing in interactively while editing the script locally.